# Briefing: what to settle before triggering a TRES Finance report

**Scope.** The tres-report-create skill in the TRES Finance plugin for Claude Code is a read/export skill. It instructs Claude never to run mutations that modify data on the TRES platform.

**Inputs.** Claude confirms the report type with the user first, along with the date range when the report requires one. Unless the user says otherwise, `currency` defaults to `"usd"` and `outputFormat` to `"CSV"`.

**Naming.** The `exportName` is later used to find the report row. Giving each run its own name, for example by adding the date or a timestamp, keeps that lookup from landing on an earlier report that shares the name.

**Types.** GraphQL variables for the trigger must be declared precisely, since a mismatch returns HTTP 400 and no report is made.

| Variable | Required type |
|---|---|
| `outputFormat` | `ReportOutputFormat` |
| `timestamp_*` | `DateTime` |
| list filters | `[String]` |

**Special reports.** Ordinarily the trigger query is chosen from the report's `entitiesType`. Two reports need extra care:

- `COST_BASIS_INVENTORY` is an exception to that mapping and is triggered through the `transaction` query. It requires exactly one `children_Asset_AssetClass_In` value, an asset-class id, and errors otherwise.
- `ROLLUP_BREAKDOWN` requires `identifier_In`, the rollup parent hashes to decompose. Without it the report is empty.

Both of those parameters are list filters, so both are declared as `[String]`.

**Full values.** Transaction hashes, addresses, report IDs and `identifier_In` values are always passed and displayed complete. The skill prohibits truncating or shortening them.